Zero data retention eligibility covers threshold compaction on `/v1/messages` with `context_management`, with one qualification: restrictions apply to Covered Models. Threshold compaction, in beta on the Claude Messages API, summarizes older context on the server when a token threshold is reached. Its server-side results come back in the API response, and they are round-tripped statelessly through that response.